The seo-ai-visibility audit checklist, included in Anthropic's Small Business plugin, checks two pieces of HTML metadata on every page. A title tag passes if it is present, unique, under about 60 characters and says what the page is. A meta description passes if it is present, unique, under about 155 characters and reads like a person wrote it. Both length limits are stated as approximate.